An energy company with data centers in several countries has asked its procurement manager, Kwabena Osei, to find out whether it can host Claude at one of them and whom to approach about it.

The offering that fits is Claude via AWS AI Factories, which Anthropic announced on Dec 2, 2026. It runs Claude in an enterprise's own data center on a dedicated deployment that AWS builds and operates. Availability is limited to approved geographies, so Kwabena can't assume that every one of the company's sites is eligible. Although AWS builds and runs the deployment, the contact Anthropic names is on its own side: enterprises that want to ask about running Claude in their own data center should contact their Anthropic account team. Kwabena's next step is to bring that team the question, along with the locations his company has in mind.